**List RBAC Groups and Get RBAC Group (Claude API, beta Organization endpoints)**

List RBAC Groups is the Claude API call that returns the RBAC (role-based access control) Groups in the Claude Enterprise tenant. Its companion, Get RBAC Group, retrieves a single group when given that group's ID in the path. Both are GET requests under the beta Organization endpoints.

```
GET /v1/organizations/rbac_groups
GET /v1/organizations/rbac_groups/{rbac_group_id}
```